Hana, on a hospital IT help desk, gets a ticket. The company sign-in settings for Claude Desktop were pushed from the team's configuration server, yet they take effect only after each employee approves them.

That is the expected behavior in Claude Desktop on third-party (3P). The `inferenceIdpOidc` key (since version 2.7032.0), which describes the organization's OpenID Connect identity provider, is labeled consent-required. A value that a bootstrap server delivers applies only after the user approves it, unless machine-scoped device management set that server's address. The `trustBootstrapDelivery` key overrides that default.

Hana's team can therefore remove the approval step by setting the bootstrap server's address through machine-scoped device management. They can also set `inferenceIdpOidc` somewhere else: a value in an MDM profile, the local configuration file or the Enterprise Admin Console needs no approval.